Gareth is a wedding photographer whose bookings can hinge on answering a last-minute email quickly. He wonders whether an assistant that flags what needs him each morning would let him stop looking at his inbox altogether.

Anthropic's own warning about Claude Duet, its proactive agent powered by Opus 5.5, bears directly on that plan. Claude Duet is a research preview, and Anthropic names three ways it can go wrong. It may misread a thread. It may miscalibrate what is urgent, meaning that its judgment of how pressing something is can be off. And it can miss something that arrives between its check-ins with the user. A client's message that lands after the morning brief is the kind of thing that third warning covers, so silence from Claude Duet does not prove to Gareth that nothing urgent has come in.